# Worked example: listing a remote MCP server

A team runs a recipe-planning app and has built a remote MCP server for it. They want it in Anthropic's directory, the catalog of plugins and connectors inside Claude. An Owner of their Team plan organization opens the developer portal at claude.ai/directory/manage, selects **Submit new**, chooses **MCP connector** and supplies the server's URL.

**The scan.** Like every connector submission, theirs is scanned automatically for policy compliance.

**The wait.** The product manager asks for a date to announce. The engineer can't give one, because review time isn't fixed. She checks the portal, which shows the submission's current state.

**The approval.** The submission gets the default result: approval as a Community connector. Publishing is the next step, and it belongs to the team, so they publish it.

**The monitoring.** Now listed, the connector has a dashboard with server health and usage by tool. The engineer uses it to see how much each tool is used. Had the team submitted only a plugin bundle that referenced the server, the plugin's **Usage** tab wouldn't have broken usage out by tool.

**The follow-up requests.** Marketing asks two questions. First, can new users sign up for the recipe app while they connect? Adding Claude as a sign-in option does that, but it is offered for Verified MCP connectors, and this listing is Community. Second, where do they apply for the Verified label or a more prominent spot? There is no separate application for either. Anthropic decides both the label and the listing's placement.